**Q: What are the cutoffs for the health badge on a Claude directory server? And do my tools' own error results drag it down?**

The health badge in the Claude developer portal (metrics are in beta) is based on request errors as a share of tool calls in the last 30 days:

- **Healthy**: 2% or less
- **Worth a look**: above 2%
- **Degraded**: above 5%

Errors that a tool returns in its own result are excluded from request errors, so they don't lower the badge. Authentication failures do count: a tool call rejected for an authentication problem is a request error for this purpose. A server with many auth rejections can therefore move to Worth a look or Degraded even when its tools work correctly.